It is late on release day, and a web developer has spent the afternoon having Claude Code rework a login form. Before shipping, he wants to see exactly what was altered, and he wants to know whether the edits opened any holes that an attacker could use.

Claude Code has a command for each check. He runs `/diff` to see what changed. He then runs `/security-review`, which checks the diff for security vulnerabilities.

```
/diff
/security-review
```

He sends them as separate messages, each with the command at the start. `/security-review` is distinct from `/code-review`, which checks the current diff for correctness bugs, so for a question about vulnerabilities in his changes `/security-review` is the one to run.